The `supplier-escape-to-alternate-source` chain in the Claude for Manufacturing plugin starts alternate sourcing after a supplier causes a defect, and it states plainly what it does not move: requalification lead time. Qualifying an alternate supplier takes as long as sample parts, first article inspection and PPAP (Production Part Approval Process) take. What the chain compresses is the dead time before anyone starts sourcing.